**Printing streamed Claude text in Rust, then token usage**

*Anthropic Rust SDK. Need to print text live to the terminal and show the output token count at the end. Snippet?*

Open an accumulating stream, pull events with `try_next()`, and ask each event for its text with `text_delta()`. That method gives an `Option`, so `if let Some(text)` prints a chunk only when the event carries one. Once the loop finishes, `final_message()` returns the assembled message, and the count is in `message.usage.output_tokens`.

```rust
let mut stream = client.messages().create_stream(params).accumulate().await?;
while let Some(event) = stream.try_next().await? {
    if let Some(text) = event.text_delta() {
        print!("{text}");
    }
}
let message = stream.final_message().await?;
println!("\n{} output tokens", message.usage.output_tokens);
```

Here `client` is your SDK `Client` and `params` is a `MessageCreateParams` value. The Rust SDK is in beta, so minor releases before 1.0 can include breaking changes.